**Can I archive just one subagent's thread, not the session?**

Claude Managed Agents (beta) has a dedicated operation for that, ArchiveThread. A session thread is the event stream belonging to one subagent in a multiagent session. Archive it with a `POST` that names both the session and the thread:

```
POST /v1/sessions/{session_id}/threads/{thread_id}/archive
anthropic-beta: managed-agents-2026-04-01
```

This is a different endpoint from ArchiveSession, `POST /v1/sessions/{session_id}/archive`, which targets the session itself. With the Python or TypeScript SDK, call `client.beta.sessions.threads.archive`. Go users call `client.Beta.Sessions.Threads.Archive`.